Searching a cosmetics retailer's codebase for "Bundle Domain" turned up nothing, although the phrase appears in several logged failures from the job that manages which sites Claude may reach. The developer also wants to know which HTTP statuses her handler should expect.

"Bundle Domains" is the name that Claude Tag API error messages use for a Bundle's domain entries, the rules that allow or block hosts. The API is a beta for Claude Enterprise organizations only. Domain errors come from requests to change those entries. They have status `400`, as with `domain_read_only` and `domain_limit_exceeded`, apart from `domain_already_exists`, which has status `409`. Since several causes share `400`, the handler should read `error.details.error_code` when the response holds it and go by the status when it doesn't.